**Is Rome2Rio something I can actually use inside Claude, or is it only a standalone travel service?**

You can use it with Claude. Rome2Rio is listed as a plugin in the Claude marketplace on claude.com, where it carries the tagline "Discover how to get anywhere". The listing sums up its purpose in one sentence: "Rome2Rio helps you figure out how to get anywhere in the world." To add it, open the Rome2Rio page in the marketplace's plugin listings and use the button labeled "Add to Claude", which opens in a new tab. The page's address is https://claude.com/marketplace/plugins/rome2rio.